**If my handler returns a 4xx, Anthropic takes that as "don't resend," right? Only 5xx gets retried?**

Not for Claude Managed Agents (beta) webhooks. Responses fall into three groups:

1. Any `2xx` acknowledges the event.
2. A `3xx` disables the endpoint on that first attempt, with no retry, because redirects are never followed.
3. Any other failure, 4xx included, counts against the endpoint and is retried.

Retries are limited. Per endpoint and event, Anthropic makes up to three attempts in total, spaced by jittered exponential backoff of 5 to 120 seconds, and the event is dropped once the last one fails. For an event type your code chooses to ignore, reply with a `2xx` so it's acknowledged.